**`CLAUDE_CODE_PLUGIN_KEEP_MARKETPLACE_ON_FAILURE`**

`CLAUDE_CODE_PLUGIN_KEEP_MARKETPLACE_ON_FAILURE` is an environment variable added in Claude Code 2.1.90. It tells Claude Code, Anthropic's terminal coding tool, to keep the existing plugin marketplace cache when `git pull` fails. The changelog describes the variable as useful in offline environments.